One request yields a call for the MUG-7 record, a second yields a call for supplier SUP-2, and a third yields the answer. In Anthropic's inventory agent example for the Claude API, these three requests to `claude-opus-5-6` count as a single assistant turn. New reasoning shows up in the second and third responses, each time following a tool result that was just returned. Thinking again after every result, within a turn that stretches over several requests, is called interleaved thinking.